**I only want to show people a cost message when they change models in Claude Code, not get in their way. Do I have to use "ask" or "deny" for any text to show up?**

No. Claude Code displays any `systemMessage` returned by a PreModelSwitch hook, whichever decision is reached. A hook whose only job is reporting can print a JSON object with that one field and exit 0:

```json
{"systemMessage": "This switch re-sends about 180k tokens to the new model."}
```

Build the text from the hook's input fields, such as `context_tokens` (tokens the next request re-sends) or `estimated_cache_write_usd` (the estimated cost of caching them on the new model). PreModelSwitch fires before a model switch you or a client requested and needs Claude Code v2.1.251 or later.